The **Claude's connectors** tab, found under **Claude's access** at `claude.ai/admin-settings/claude-tag`, also lists Claude Tag's federated connections. After an admin connects a gateway, AWS role, Google Cloud identity, or authorization server through **Federated agent access**, that connection appears on the tab as a connector. The admin manages the connection from there.